Access on two sides is needed to link GitHub Actions to Claude. On GitHub, you must be allowed to change a repository's workflow files and to grant `id-token: write`. On the Anthropic side, your Claude Console access has to let you create federation rules, federation issuers and service accounts in your organization. One value must also be at hand, the Anthropic organization ID, and the Console's Organization page (`platform.claude.com/settings/organization`) displays it. With those in place, you meet the requirements for setting up Workload Identity Federation for GitHub Actions.